**Q: My pipeline got exit code 2 from `claude plugin eval`. Does any nonzero code mean a case failed?**

No. In Claude Code (v2.1.269 or later), the exit code of `claude plugin eval` reports how the run ended, and `2` means a partial run, such as one stopped by `--max-cost-usd`.

| Exit code | Meaning |
| :- | :- |
| `0` | Every case meets the threshold and nothing else failed the run |
| `1` | A failing case, a load error, an untrusted plugin directory, a run that ended on an API error, or another failure |
| `2` | A partial run |
| `130` | Interrupted |
| `143` | Terminated |

Code `1` is also broader than a low score, since load errors and API errors produce it too.